A retired schoolteacher has her parents' wedding pictures and a stack of old family portraits, all in black and white, saved in her MegaScenes library. She would like to see them in color but worries that a tool might rearrange the scene or change who appears in it.

Colorize Photos, a plugin listed in the Claude marketplace, addresses this. Its listing says it takes black and white photos from a person's MegaScenes library and brings them back to color. The subjects it names are family photos, old portraits, weddings and places, which covers both of her sets. On her worry, the listing states that the colored versions keep "the same composition and the same people." To start, she opens the Colorize Photos page in the Claude marketplace and selects "Add to Claude."